**Q: I'm designing a table to store Claude project records from the Compliance API. Which fields should I expect per project?**

Each project in the `data` array of `GET /v1/compliance/apps/projects` (List projects) has these fields:

- `id` and `name`: the project's identifier and name
- `created_at` and `updated_at`: creation and last update timestamps
- `deleted_at`: when an end user deleted the project, or null
- `href`: the URL to view the project in claude.ai, or null
- `is_coordinated`: true if its conversations are remote sessions, false if they are chats
- `is_private`: the project's visibility
- `organization_uuid`: the UUID of the organization it belongs to
- `user`: creator information, or null

There is also `organization_id`, a tagged ID such as `org_abc123`, but that field is deprecated. Allow nulls in the columns for `deleted_at`, `href` and `user`.